**Q: Could my sampling settings affect whether Claude output has Anthropic's watermark? We tune `temperature` per use case on Claude Opus 4.5.**

They could. As of November 16, 2026, text generated by Claude Opus 4.5 carried Anthropic's text watermark on supported platforms, and the same held for Claude Opus 4.6, Claude Sonnet 4.5, and Claude Haiku 4.5. The exception covered three parameters: when a request to one of those four models set `temperature`, `top_p`, or `top_k` to a non-default value, the resulting text might not carry the watermark.

Your tuned requests therefore can't be assumed to be watermarked. The Claude Help Center article "How Claude marks AI-generated content" lists the supported platforms.